`claude plugin install` in Claude Code refuses some installs when there is no TTY (an interactive terminal). The refusal concerns plugins whose install command needs confirmation. If stdin or stdout isn't a TTY and you pass neither `-y` nor `--accept-command`, the plugin is not installed. The output says the command was only displayed, and the exit code is `1`. Note that `-y` is ignored when the command runs inside a Claude Code session.